**Claude's vision capabilities inside an Agent Skill**

Claude's vision capabilities help analyze layouts and structures, and an Agent Skill can use them whenever its inputs can be rendered as images. For a PDF form, the Skill's instructions begin with a conversion step:

```bash
python scripts/pdf_to_images.py form.pdf
```

Claude then analyzes each page image to identify form fields, seeing their locations and types visually. The `pdf_to_images.py` script in this example is one that the Skill author needs to write.